**Q: I can describe the customers I want, but I don't have names yet. How does the Apollo plugin turn that into a lead list?**

Use `/apollo:prospect`, one of the skills in the Apollo plugin for Claude Code and Cowork. You describe your ICP (ideal customer profile) in plain English, and the skill runs this pipeline against Apollo.io:

1. It searches for companies that match.
2. It bulk-enriches their firmographic data, meaning company-level attributes.
3. It finds decision makers.
4. It reveals their contact info through bulk enrichment.
5. It returns a ranked lead table with ICP fit scores.

Bulk enrichment in this skill consumes 1 Apollo credit per person in the batch.